A coordinator agent in Claude Managed Agents (beta) may delegate to subagents while a dynamic workflow run works through hundreds of documents in the same session. The threads that the server creates for the run, which carry its `workflow_run_id`, use up none of the session's allowance for child threads. That allowance is the 25-child-thread limit, and it leaves workflow run threads out of its count.